An associate at an investment firm does most of her drafting in Claude and wonders whether a finance-focused partner offers a way to bring institutional knowledge into those conversations. Browsing the Claude marketplace on claude.com, she finds the entry for Hebbia, which carries the tagline "AI for financial rigor".

The listing describes what the connection is for in one line: "Bring Hebbia's institutional intelligence into Claude." The piece that does this is the Hebbia MCP server, which exposes a set of tools to Claude. Her next step is on the same page, at https://claude.com/marketplace/plugins/hebbia, where the "Add to Claude" link opens in a new tab.